Error handling in a custom verifier for the beta Access Transparency transparency log should separate mistakes in the request from failures of the log. Entries are only ever appended, so the log is meant to extend every checkpoint it has signed. If the tree size you sent to the Compliance API's `consistency` endpoint came from a checkpoint the log really signed for you, and the log can no longer prove that it extends that checkpoint, the result is a verification failure, not a usage error.